**Planned memory instead of ad hoc notes**

Picking up a build exactly where the last agent session stopped depends on what that session wrote down. For a project that needs many sessions, the files holding this state should be designed on purpose instead of being jotted down whenever something comes up. Memory then works as a means of recovery, with each session resuming from the last recorded state. For the Claude API's memory tool, which stores files across conversations, this approach is the multisession software development pattern.